A developer may want to build something interactive that runs inside an AI client. The Model Context Protocol (MCP), an open-source standard that links AI applications with external systems, covers this goal in addition to servers and clients. Interactive apps of this kind, which run within AI clients, are called MCP Apps.